### Where do my per-request domain filters go in Claude Managed Agents?

*Every Messages API call I make passes `allowed_domains` on the web search server tool. I'm porting this to Claude Managed Agents. Do I attach the list to each message I send?*

No. In Claude Managed Agents you configure the list once, on the agent, and stop sending it with each request. The names carry over unchanged: `allowed_domains` (the only hosts the tool can reach) and `blocked_domains` (hosts it cannot reach). Put one or the other, never both, on the tool's `configs` entry in the prebuilt toolset `agent_toolset_20260401`. The `web_search` and `web_fetch` tools each carry their own list.

```json
{
  "type": "agent_toolset_20260401",
  "default_config": { "permission_policy": { "type": "auto" } },
  "configs": [
    {
      "type": "web_search",
      "name": "web_search",
      "enabled": true,
      "allowed_domains": ["arxiv.org"]
    },
    { "type": "web_fetch", "name": "web_fetch", "enabled": false }
  ]
}
```